**Q: One Java helper builds all our Claude API requests, and it never calls `.thinking(...)`. We route to several models. Do they all treat that the same way?**

They don't. A request that leaves out `.thinking(...)` gets one of three behaviors, depending on the model:

- **Claude Opus 4.7 and Claude Opus 4.8:** the request runs with no thinking.
- **Claude Opus 5:** thinking is on by default, so the request runs adaptive thinking, the mode in which Claude decides when and how much to think.
- **Claude Opus 5.5, Claude Opus 5.6 and Claude Sonnet 5.6:** thinking is always on.

To get adaptive thinking on all six models, add this call to the helper:

```java
.thinking(ThinkingConfigAdaptive.builder().build())
```

It turns thinking on for Opus 4.7 and Opus 4.8. On the other four models it is equivalent to omitting the call.